**Can a Claude Managed Agents session budget be lowered, or only raised? And what number is safe to pick?**

Either direction works. The one rule is that the new cap must be strictly greater than the session's consumed list cost, its usage so far at public list rates. A session capped at `"4000"` ($40.00, since amounts are cents) that has consumed $12.30 can drop to `"2000"`, but `"1200"` returns a 400:

```
budget.max_list_cost must be greater than the session's consumed list cost
```

Work out the new value from the session's reported `usage.list_cost`, not from the old `max_list_cost`. This matters most for a paused session, where consumed cost usually sits a fraction past the old cap.